A Java developer who wants to call Claude Managed Agents from a Maven project first needs the Anthropic SDK on the classpath. Three coordinates identify it: group `com.anthropic`, version `3.24.0` (the release the Java Managed Agents examples install), and the artifact name, which is `anthropic-java`. Once that dependency is added, the beta agent, environment and session calls become available through the SDK client.

```xml
<dependency>
    <groupId>com.anthropic</groupId>
    <artifactId>anthropic-java</artifactId>
    <version>3.24.0</version>
</dependency>
```